Upscaling a video, stabilizing it, denoising it or converting its frame rate are tasks that a user can start from an AI agent on a Windows PC, with the processing handled by an NVIDIA RTX GPU. The Claude marketplace plugin listed for these four jobs is AI Video Enhancer Studio, which gives the agent access to the Windows software of the same name.